`system` in a Claude API request can be written as an array of text blocks, and that form gives a prompt-caching marker a block to attach to. When one large system prompt is shared by many requests, the breakpoint belongs on the last block of the array:

```json
"system": [
  {"type": "text", "text": "<large shared prompt>", "cache_control": {"type": "ephemeral"}}
]
```

The breakpoint covers the rendered prompt up to that block. The shared text has to be byte-identical across requests, since caching matches on exact prefix bytes.